Exactly 20 cost centers come back each time a finance systems developer queries his company's Claude project labels, although he knows there are about 70. He suspects the rest were lost.

Nothing is lost; he is seeing one page. List Project Tag Values in the Claude Admin API, which returns the values on a project tag key's list, has an optional `limit` query parameter for the number of items per page. It defaults to `20` and accepts `1` to `100`. Raising it fits his list into a single response:

```
GET /v1/organizations/apps/project_tag_keys/{project_tag_key_id}/values?limit=100
```

For a list longer than 100 values, he passes the response's `next_page` cursor as `page` to continue. Requests need the header `anthropic-beta: ce-project-tags-2026-10-09`, as the Admin API for project tags is in beta for eligible Claude Enterprise organizations.